Hana is writing a thin wrapper function for her logistics company's backend. The function looks up details of stored shipping documents through the Claude API, and she has to decide which request headers it should expose as arguments and whether any of them must always be filled in.

For the Files API's Get File Metadata endpoint, `GET /v1/files/{file_id}`, two headers are defined: `anthropic-version` and `anthropic-workspace-id`. Both take string values and both are optional, so Hana can make each one an optional argument. Authentication is sent separately from these two.

A direct Claude API call with the version header looks like this:

```bash
curl https://api.anthropic.com/v1/files/$FILE_ID \
    -H 'anthropic-version: 2026-10-21' \
    -H "Authorization: Bearer $ANTHROPIC_API_KEY"
```

The workspace header appears in the equivalent request for Claude Platform on AWS, written as `-H "anthropic-workspace-id: $ANTHROPIC_AWS_WORKSPACE_ID"`.